**Q: A new Claude Console organization just appeared next to ours under our parent org. I'm new to administering this. Where would I see that it was made?**

Look in the Claude Compliance API's activity feed for the type `platform_organization_created`. It records that an owner of the organization created a Claude Console organization under the same parent organization.

```http
GET /v1/compliance/activities?activity_types[]=platform_organization_created
```

The endpoint lists activities for the authenticated tenant, which is your parent organization, or your own organization if it has no parent. A related but separate type, `parent_organization_child_attached`, records an organization being attached to a parent organization. If you aren't sure how the new organization arrived, include both values in `activity_types[]`.